# Code review: making Claude wait for an MCP task in a Claude Code terminal session

**Goal of the change:** in an interactive terminal session, have Claude wait for a build tool's MCP task (a job that the MCP server runs after answering the tool call with a task) instead of letting it run in the background.

```json
{
  "env": {
    "CLAUDE_CODE_MCP_AUTO_BACKGROUND_MS": "0"
  }
}
```

**Comment 1: the scope is wider than tasks.** This `settings.json` block is valid, but `CLAUDE_CODE_MCP_AUTO_BACKGROUND_MS` at `0` makes Claude wait for every MCP tool call until the call ends. Confirm that you want this for all tools.

**Comment 2: consider the other variable.** Setting `CLAUDE_CODE_DISABLE_MCP_TASK_BACKGROUND` to `1` in the same `env` block makes Claude wait for a task's result. It has two caveats. While automatic backgrounding is on, the call still moves to a background task after two minutes by default. You also need to stay in the session until the call ends, because exiting or backgrounding the session loses the result.

**Comment 3: waiting brings the time limits back.** Outside cloud sessions and claude.ai chats, a task in the background has no Claude Code time limit by default. The tool call time limits, including the wall-clock limit and the idle timeout, apply until the server answers the call with the task. Once you make Claude wait, they cover the whole task. Answered status checks count as activity for the idle timeout.

**Comment 4: `Esc` affects the job.** While Claude waits, pressing `Esc`, reaching the wall-clock limit or reaching the idle timeout ends the call, and Claude Code asks the server to cancel the task. Anyone who adopts this setting should know that a long build can be cancelled in any of those ways.